**Q: Every month I export numbers from different ad dashboards and try to line them up in a spreadsheet. Would Opus Growth handle that comparison for me?**

According to its Claude marketplace listing, Opus Growth puts ad accounts side by side over the same dates and the same metric. The listing names six platforms for this comparison: Google Ads, Meta Ads, TikTok Ads, LinkedIn Ads, Microsoft Advertising and ChatGPT Ads. Holding the date range and the metric constant means that each account is shown on the same basis as the others. If your monthly exports come from those six platforms, they fall within what the plugin's listing describes.